**Same sessions, two savings figures**

Both 82% and 86% are correct caching savings for one set of Claude Sonnet 5.5 triage sessions on the Claude API. The higher number, equal to a 7.3-fold reduction, applies list prices as of October 12, 2026. The lower number applies the $0.20 USD per million tokens charged at the model's launch for reading cached input. An estimate of prompt caching savings therefore needs the current cache-read price of the specific model.